**How to start the tinyshop web page and check it against its rules**

tinyshop is a sample shop service in Anthropic's claude-cookbooks repository, at `managed_agents/example_data/pr_review/tinyshop`. Its `RULES.md` describes a web page and the behaviour that the page must show.

**1. Start the server.**

```
python -m tinyshop.web --port 8000
```

The command serves one page on 127.0.0.1, with the same demo data every time. The page calls the API as JSON and uses the `X-User` header to say who is signed in.

**2. Check who sees what.** A customer may read only their own orders, while staff and admins may read any order. The staff panel should show only to staff and admins. Hiding the panel is not the only protection, because the server checks every action anyway. Refunds, imports and exports of data about more than one customer are reserved for staff and admins.

**3. Page through orders.** Going forward and back through a person's orders should show each order exactly once, in the order it was placed.

**4. Click twice.** A second click while the first is still on its way should do nothing.

**5. Type an amount.** The page should read it to the cent or refuse it before anything is sent.

**6. Trigger a refusal.** The page should show why the action was refused and stay as it was, with the same person, order and page of orders.

**7. Check the labels.** Every control needs a label that a screen reader reads out.

Any times encountered in the service fall under a rule that applies everywhere: they are timezone-aware and in UTC, and a time without an offset is bad input.